**Using PHI with a model that requires 30-day retention**

Turning on 30-day retention in a Claude API workspace opens access to Covered Models such as Claude Opus 5.6, but it may put that workspace off limits for protected health information (PHI). That is the case when the organization's Business Associate Agreement (BAA) extends to PHI only under zero data retention. PHI has to be held back until Anthropic support or the account team confirms that a suitable setup is in place. The setup to ask them about is a separate HIPAA-ready organization.